**Base64, URL or file ID: which one?**

*The Claude API takes images and PDFs three ways. Is there a quick rule for picking?*

The best way depends on where the file is, how big it is and how many of your requests include it. Ask these questions in order:

1. Does the file have a public URL? If so, send it by URL. An image URL must start with `https://`.
2. If not, is the file large, or does it go in many of your requests? In that case, upload it once with the Files API and send the file ID, the short string that names the stored file.
3. Otherwise, send it as base64, which writes the file as text inside the request.

A small local screenshot used in one request ends up at step 3, while a large local PDF stops at step 2.